A travel-guide startup wants an assistant that looks up destinations online, reads the team's draft files, and writes small scripts to tidy data. The engineers have started sketching their own search wrapper and file reader.

Those abilities already exist in Claude Managed Agents (beta) as the pre-built agent toolset. It lets an agent, the saved configuration that sessions use, write code, read files, search the web and more. One entry in the agent's `tools` list enables it: `{"type": "agent_toolset_20260401"}`. In the Python SDK:

```python
agent = client.beta.agents.create(
    name="Travel Researcher",
    model="claude-opus-5-6",
    tools=[{"type": "agent_toolset_20260401"}],
)
```

Because `tools` combines pre-built tools, MCP tools and custom tools, the startup can still add a custom tool for something specific to its business alongside the toolset.